**Q: Can we make people check Claude Tag's results before they post in a Slack channel? And would that stop it from seeing sensitive data?**

Yes to the first question on an Enterprise plan, and no to the second. An Owner can turn on `Require human review of every message`, found in the Personal connectors settings on the Claude Tag admin page. With it on, the person who made the request has to review every result before it posts.

The setting limits what reaches the channel. It doesn't limit what Claude Tag reads, so a member's personal connectors still reach whatever that member's account can. If your organization handles protected health information, don't treat this review as a way to keep it out of Claude Tag's reach.